The per-round table in a `/claude-api hillclimb` report summarizes each iteration of improving a Claude-powered app against a fixed eval. Its columns are the round, a one-line description of the change, the train score, the test score, and the guardrail columns (other metrics watched alongside the target score) with their ratios to baseline. Only deltas that clear noise are flagged. The remaining deltas are suppressed or greyed out, which directs attention to the numbers that actually moved.